Bracket notation is how the Claude Enterprise Spend Limits API serializes list query parameters. The parameter name is followed by `[]` and repeated once for each value in the list. This query string supplies two values for the `user_ids[]` parameter:

```text
user_ids[]=user_01AbCdEfGh&user_ids[]=user_01JkLmNoPq
```

The API's other list parameters, including `period[]`, `status[]` and `actor_ids[]`, take multiple values in the same way.